**Env checklist for MCP tunnel provisioning auth, please. Also, is the workspace ID a must?**

The workspace ID is optional. `setup init`, the provisioning command for MCP tunnels on Claude Platform (research preview), authenticates through Workload Identity Federation (WIF) and reads these environment variables:

- `ANTHROPIC_FEDERATION_RULE_ID` gives the federation rule.
- `ANTHROPIC_ORGANIZATION_ID` gives the organization.
- `ANTHROPIC_WORKSPACE_ID` gives the workspace and may be left unset.
- `ANTHROPIC_IDENTITY_TOKEN_FILE` or `ANTHROPIC_IDENTITY_TOKEN` supplies the identity token, and exactly one of the two must be set.

An Admin API key is no substitute, because the MCP tunnels endpoints don't accept one. They require a WIF-obtained access token with the `workspace:manage_tunnels` scope.